**Each sub-agent only grabs its own three months, right?**

I figured one PDF per quarter means one quarter of numbers per report in the Cookbook's Haiku sub-agent example.

**Answer:** The reports cover more than that. In the sample output of "Using Haiku as a sub-agent" (Claude Cookbook, Python), the Claude Haiku 5.5 sub-agents, each reading one Apple earnings PDF, also extracted cumulative figures. The Q4 report adds tables comparing full fiscal year 2023 with 2022, where total net sales are $383,285 million versus $394,328 million. The Q3 report adds nine-month year-to-date tables, with total net sales of $293,787 million versus $304,182 million. Period labels such as "FY 2023" and "9M FY2023" distinguish the cumulative tables from the three-month ones.